To add a URL as digital signage content for Zoom Rooms, a caller sends `POST` to the same path that lists signage items with `GET`. That add call has the operation ID `AddadigitalsignageURL`. Fetching an item, editing its attributes or deleting it uses the item's `{contentId}`. The partner-built Zoom plugin in anthropics/knowledge-work-plugins lists these Zoom Rooms Content operations at `/rooms/content/digital_signage/contents`.

```
POST   /rooms/content/digital_signage/contents               AddadigitalsignageURL
GET    /rooms/content/digital_signage/contents               GETListdigitalsignagecontentitems
GET    /rooms/content/digital_signage/contents/{contentId}   Getdigitalsignagecontentitem
PATCH  /rooms/content/digital_signage/contents/{contentId}   Updateadigitalsignagecontentitemattributes
DELETE /rooms/content/digital_signage/contents/{contentId}   Deleteadigitalsignagecontentitem
```